When someone edits the shared instructions or plugin list that Claude uses across a cosmetics brand's Slack channels, the team that maintains it wants a ticket opened. The developer needs to know which event to watch and how to tell whose package changed.

That package is a Claude Tag Bundle, called a proxy profile in Activity Feed event names. A change to its instructions, repositories or plugins records `ccr_agent_proxy_profile_updated`. The Bundle's `id` is in `profile_id`, so a table from Bundle `id` to team routes the ticket.

The same field works for the Bundle's other `ccr_agent_proxy_` events, covering attachments, credentials and rules, except for some replaced secrets; the router needs a fallback for those. Recording requires the Compliance API to be on. The Claude Tag API is in beta for Claude Enterprise organizations only.